**I got a 403 reading a Claude Tag Slack workspace. How do I tell why?**

*"My request to fetch a Slack workspace returns 403. I always took that to mean one thing, so is there any more detail hiding somewhere?"*

There is: look at `error.details.error_code` in the response body. The Claude API's beta Get Slack Workspace endpoint (`GET /v1/organizations/claude_tag/slack_workspaces/{id}`) lists four codes that all share HTTP status 403:

- `api_key_scope_missing`
- `claude_tag_writes_not_enabled`
- `compliance_configuration_restricted`
- `organization_level_scoped_api_key_required`

Because the status is identical, branch on the code to distinguish them. Your handler should also expect the general HTTP errors that any API method can return, plus a 503 when `include_inherited=true` is set and a settings level could not be read.